**Bedrock endpoint for the 5.2 models?**

Use `bedrock-runtime`. It's the only Amazon Bedrock endpoint that serves Claude Fable 5.2 and Claude Mythos 5.2. On that endpoint you identify the model with an inference profile ID, which differs from the model ID used on the Claude API. Examples are `global.anthropic.claude-fable-5-2` for Claude Fable 5.2 and `global.anthropic.claude-mythos-5-2` for Claude Mythos 5.2. Having the ID isn't enough for the second model: Claude Mythos 5.2 is available only to organizations verified through Anthropic's verification programs, such as the Cyber Verification Program.